**`role_arn` in the `assume_role` block**

`role_arn` names the IAM role that the Claude apps gateway assumes for an Amazon Bedrock upstream, within the `assume_role` block (Claude Code v2.1.281 or later). Its value is an `arn:aws:iam::` or `arn:aws-us-gov:iam::` ARN. Give that role the Bedrock permissions the upstream needs, including `bedrock:CountTokens`. When the upstream also sets `guardrail`, add `bedrock:ApplyGuardrail`.

```yaml
    assume_role:
      role_arn: arn:aws:iam::222222222222:role/claude-gateway-bedrock
```